`memory/projects/{name}.md` holds the details of one project in the memory system of Anthropic's productivity plugin, found in the anthropics/knowledge-work-plugins repository. Asked by a user to remember a project, Claude is told by the plugin's memory-management skill to create or update this file. A project that is current is also listed under Active Projects in CLAUDE.md, the compact working-memory file. Claude is to capture codenames and informal names too; the skill's made-up examples are "Phoenix" and "the migration."